**I learn best from something whole. Could someone paste every argument needed for Claude Opus 5.6 to produce slides, with nothing left out?**

This Python call uses Anthropic's pre-built `pptx` Agent Skill (a package of instructions and files that Claude loads when relevant) on the Messages API:

```python
response = client.messages.create(
    model="claude-opus-5-6", max_tokens=16000,
    container={"skills": [{"type": "anthropic", "skill_id": "pptx", "version": "latest"}]},
    tools=[{"type": "code_execution_20260521", "name": "code_execution"}],
    messages=[{"role": "user", "content": "Create a 3-slide presentation on X"}],
)
```

`container` makes the skill available inside the execution container, and the code execution entry in `tools` is what runs it, so both are required. There is no beta header. Replace X with your topic. The finished `.pptx` is written inside the container, and you download it by passing the file ID from the response to `client.files.download(file_id)`.